**Q: Does Claude Tag keep one big conversation per Slack channel? I assumed all the threads in a channel fed into the same session.**

They don't share one. Each thread Claude participates in gets a session of its own, and that session holds just that thread's conversation.

Some channels, though not all, have one additional session that belongs to the channel itself. Claude works from it at the channel's top level, outside any thread. For instance, when Claude replies to a top-level message in which nobody mentioned it, the channel's session is the one answering.

The distinction matters for `@Claude !restart`: inside a thread it replaces the thread's session, and at the top level it replaces the channel's.